The operations lead at a drone-photography firm keeps a recurring calendar reminder to update by hand who has top-level control of the company's Claude Console organization. She asks a developer whether the staff-directory tool could take over the chore.

The Admin API on Claude Platform is the fit. On January 7, 2027, it gained the ability to manage admins, which is the work the reminder covers. The change applied to most Claude Console organizations, and "most" leaves some out, so the developer should confirm that it covers the firm's organization before deleting the reminder.

A second change from the same date affects the design. On January 7, 2027, API keys also lost, by default, the ability to perform sensitive actions such as inviting members in a Claude Console organization. The developer should keep that default in mind when choosing the credential for the directory tool.